Something in a bird-identification journal keeps breaking long chats, and the developer doesn't know which part of the code is responsible. The Claude API returns a 400 `invalid_request_error` containing "The block is bound to a different conversation."

The error means that a thinking block, the model's earlier reasoning sent back in the history, failed the prefix check. Debugging it is a comparison between two requests: the failing one and the one sent when the model produced that block. The error starts with the block's position, which shows where to look. The developer compares three things:

1. `system`
2. `tools`
3. The messages before the failing block

In this app, the comparison reveals a cleanup job that rewrote species names in old user messages. To stop new conversations from failing, the developer keeps the history append-only, adding new messages at the end and leaving earlier ones as they were sent.